An IT administrator supporting a legal team is about to update their plugins. The general counsel spent an afternoon answering setup questions and asks whether the update will erase those answers, and where they are kept.

For the `ai-governance-legal` plugin in Anthropic's claude-for-legal repository, the configuration survives plugin updates. The cold-start-interview skill, run as `/ai-governance-legal:cold-start-interview`, writes the practice profile from the interview plus the seed documents the team provided. It stores that profile at this path:

```
~/.claude/plugins/config/claude-for-legal/ai-governance-legal/CLAUDE.md
```

The administrator can tell the general counsel that this file holds the team's configuration and that it remains in place after the plugin is updated. The file can also be edited directly, or setup can be re-run, when the team's positions change.